Can a developer move the beta Anthropic Terraform provider to another Claude API workspace by editing the provider block alone? Usually not, because the workspace comes from the credential, and a mismatch between the credential and the block makes the provider halt. The answer is yes only with provider 0.2.0 or later and an API key that has no workspace scope and is not an Admin API key. Such a key operates in the workspace given by the optional argument `workspace_id`.